`org_sso_toggled`, `org_domain_sso_enforcement_updated`, `org_connector_domain_guard_updated`, and `org_compliance_api_settings_updated` are the security setting changes that the Compliance API Activity Feed copies to every linked organization the setting applies to. An organization whose settings page was used to make the change holds the original activity rather than a copy. The only other copied types are sign-ins and sign-outs (`sso_login_succeeded`, `magic_link_login_succeeded`, `social_login_succeeded`, `user_logged_out`) and failed sign-ins (`sso_login_failed`, `magic_link_login_failed`).